**Scope of updated `allowed_domains` and `blocked_domains`**

`allowed_domains` and `blocked_domains` (`allowedDomains` and `blockedDomains` in Java and PHP, `AllowedDomains` and `BlockedDomains` in C# and Go) are per-tool domain filters in Claude Managed Agents, a beta feature. When a session's tool configuration is updated with new values, those values govern the rest of that session. The underlying agent retains its own filters. As with any agent update, the session has to be `idle` with no open workflow run.